**How to run an engagement census on a Claude agent's scaffold prompt**

An agent built on the Claude API usually carries scaffold instructions: standing directions about planning, reading files, testing and narrating. An engagement census reveals which of them the model actually follows, and it belongs before any trimming done to reduce cost. It uses transcripts that you already have.

1. List each instruction with the artifact that it demands. Typical artifacts are plan-file writes, forced reasoning blocks, capped or repeated reads, a test suite run after each edit, and narration phrases.
2. Choose a marker for each artifact and count its occurrences across the existing transcripts.
3. Subtract the occurrences that come from the prompt itself. If you skip this correction, static prompt text gets counted as though the model had produced it, and an ignored instruction looks active.
4. Read the corrected counts. A value near zero marks text that the model ignores. Such text is dead weight, it is nearly free as long as it is cached, and removing it will not lower cost.
5. Turn your attention to the instructions with substantial counts, since those are the ones producing actions.

Do not expect one verdict for the whole prompt. In one measured census, a forced-reasoning ritual had a count of zero everywhere, yet an instruction to write a plan file was acted on in 17 of 20 runs.

If a block remains in doubt, run a two-cell ablation: one eval cell uses the cleaned prompt opener, and the other uses the cleaned opener with the suspect block added. The test is cheap. For that forced-reasoning ritual, the cells came within 2% of each other on cost and tied exactly on the held quality gate, which showed the ritual was not load-bearing at the scale the test could detect.